An online bookshop has an agent that checks its own storefront for broken product pages. The team allowed `example.com`, yet every request to `www.example.com` is refused. They switched to `*.example.com`, and now the plain domain fails.

Both results follow from how Claude Managed Agents (beta) matches `allowed_hosts`, the list of reachable hosts in a cloud environment with `limited` networking. A bare hostname matches that exact host only, so `example.com` does not cover `www.example.com`. The wildcard `*.example.com` covers every subdomain of `example.com` and leaves out `example.com` itself. Reaching both takes two entries, shown here in the Python SDK:

```python
environment = client.beta.environments.create(
    name="storefront-check",
    config={
        "type": "cloud",
        "networking": {
            "type": "limited",
            "allowed_hosts": ["example.com", "*.example.com"],
        },
    },
)
```